`configs` is an optional parameter of the `computer_toolset_20260801` entry, which declares Claude's computer use toolset. It holds settings for the member tools (individual actions such as `screenshot` or `zoom`), keyed by member name. Each member accepts two settings: `enabled`, which defaults to `true` for all 17 members including `zoom`, and `defer_loading`, which defaults to `false` and is used for tool search. Any member left out of `configs` keeps its defaults.

```json
{
  "type": "computer_toolset_20260801",
  "configs": {
    "zoom": { "enabled": false }
  }
}
```